**Reusing the output of an expensive MCP operation**

An expensive call to an MCP (Model Context Protocol) tool, for example `mcp__plugin_api_server__analyze`, does not need to be repeated every time a Claude Code plugin command wants its output. The command can keep the results in a variable and use that stored copy for the operations that follow. The one condition for calling the tool again is that the underlying data has changed. The mcp-integration skill in Anthropic's plugin-dev toolkit recommends this in its tool-usage guide, under the heading "Caching Results".